The `"github_login"` entry in the `inputRequests` example of Model Context Protocol (MCP) proposal SEP-2322 (created 2026-02-03, Final, with the current specification authoritative) is an elicitation request, in which the server asks for user input in `form` mode:

```json5
"inputRequests": {
  "github_login": {
    "method": "elicitation/create",
    "params": {
      "mode": "form",
      "message": "Please provide your GitHub username",
      "requestedSchema": {
        "type": "object",
        "properties": { "name": { "type": "string" } },
        "required": ["name"]
      }
    }
  }
}
```

The client replies under the same key in `inputResponses` with an ElicitResult such as `{"action": "accept", "content": {"name": "octocat"}}`.